Working with both hands on the keyboard, a systems programmer wants to confirm business rules and press the side panel's buttons without clicking. In the Code Modernization plugin's early-access live progress pane for Claude Code, these are two separate mechanisms. Hotkeys work in the band above the prompt, where the rule review deck appears: from an empty prompt, digits act on the current card, such as `1` to confirm a rule and `2` to mark it wrong. The pane's own buttons are pressed by clicking, or by `ctrl+x tab` to give the pane the keyboard, followed by Tab and Enter. Where the terminal is tall enough, the pane prints this as a hint under its buttons.